`webinar:read:survey` and `webinar:delete:survey` are the granular OAuth scopes for getting and deleting a Zoom webinar survey, as listed in the Zoom plugin's scopes reference in Anthropic's knowledge-work-plugins repository. The same reference gives `webinar:write:template` for creating a webinar template and `webinar:read:list_templates` for listing webinar templates. Each of these four scopes also appears with an `:admin` suffix and with a `:master` suffix.